**Keeping the auto mode classifier in charge**

You might write a Claude Code hook that only denies certain calls and want the auto mode classifier to review the rest. Returning `"allow"` for the rest defeats that: a hook in a settings file or in a plugin's `hooks/hooks.json` can thereby approve calls the classifier would block, so even `rm -rf` can run without the classifier's approval. For calls it doesn't deny, the `PreToolUse` hook should print nothing and exit with code 0:

```bash
exit 0
```